Keeping an MCP App's controls clear of Claude's mobile navigation bar and chat input comes down to four numbers in pixels, one each for top, right, bottom, and left. Used as padding on the root container, they hold content inside the safe area. Used as `scroll-padding` on a scroll-snap container, they make items settle where the user can see them. The host supplies these values in `hostContext.safeAreaInsets.{top, right, bottom, left}`.